A ski resort's developer is about to issue a server certificate naming only one host. The lift-status and lessons MCP servers she is connecting to Claude will each be reached under their own subdomain.

The server certificate for MCP tunnels on Claude Platform (research preview) must carry `*.<tunnel-domain>` in its Subject Alternative Name (SAN), the field listing the hostnames that a certificate covers. In the manual Docker Compose flow, an extension file supplies the SAN:

```bash
cat > data/tls.ext <<EOF
subjectAltName = DNS:${TUNNEL_DOMAIN},DNS:*.${TUNNEL_DOMAIN}
authorityKeyIdentifier = keyid,issuer
extendedKeyUsage = serverAuth
EOF
```

The first line names the bare tunnel domain and its wildcard. The other two add the authority key identifier and mark the certificate for server authentication. Export `TUNNEL_DOMAIN` beforehand, then pass the file to the signing command with `-extfile data/tls.ext`.